An in-house legal team that handles its mail and scheduling in Microsoft 365 will find that product listed as another option in two connector categories of Anthropic's Legal Productivity Plugin, part of the knowledge-work-plugins repository. The servers included with the plugin for those two categories are Gmail and Google Calendar. In the plugin's files, the categories appear as the placeholders `~~email` and `~~calendar` respectively.